`POST /v1/environments/{environment_id}/archive` is the route for ArchiveEnvironment in the Claude Managed Agents beta. An environment is a resource that sessions reference, and archiving one has three effects: it turns read-only, sessions already using it carry on, and new sessions are no longer able to reference it. The archived state is terminal, since the API offers no unarchive operation. Raw HTTP calls to this route need the header `anthropic-beta: managed-agents-2026-04-01`.